Restricted Mode, part of VS Code's workspace trust feature, keeps the Claude Code VS Code extension from working. It is one of the things to check when the Claude icon isn't visible at the top right of the editor or in the Activity Bar. If you trust the folder you have open, run **Workspaces: Manage Workspace Trust** from the Command Palette.